The plan at a form-filling assistant company is settled: requests containing protected health information (PHI) remain in the current organization, and everything else moves to a fresh one. The admin now has to work out where that fresh organization comes from.

For Enterprise Frontier Safeguards (EFS) on Claude Platform, the second, PHI-free organization is set to **Customer use** and kept separate from the internal organization. There are two ways to get it. If the Verification Portal offers an organization for customer use, the admin creates or links the second organization there. If the portal doesn't offer one, she asks her Anthropic account team.

Order matters after that. She accepts the terms first, and then she sets up EFS and onboards customers in the second organization. The current organization, which still carries the PHI traffic, doesn't get EFS.